**Size limits inside `auth`, type by type**

Every credential added through the Claude Tag API (beta, for Claude Enterprise organizations only) has an `auth` object with the secret and settings for one credential type. The bounds on its fields differ by type.

A `bearer` credential keeps its secret in `headers`. The list must have at least one entry and no more than 16. Within an entry, the `name` is capped at 128 bytes and the `value` at 8,192 bytes.

A `basic` credential pairs a `username` of 1–512 bytes with a `password` of up to 8,192 bytes, the same ceiling that a header value has.

The two key-based types get the largest allowance. The `key` of a `gcp_service_account_key` credential and the `private_key` of an `oauth2_jwt_bearer` credential can each be 65,536 bytes.

An `oauth2_jwt_bearer` credential has Claude Tag sign a JSON Web Token (JWT) and exchange it for an access token, and its settings have limits too. The fields `token_endpoint`, `issuer`, `audience`, `subject` and `scope` each stop at 4,096 bytes. `jwt_lifetime_seconds`, which sets how long the JWT is valid, accepts 1–3,600 and defaults to 300.

The byte ceilings form a short ladder: 128 for a header name, 512 for a username, 4,096 for the endpoint and claim fields, 8,192 for a header value or password, and 65,536 for a key. A request that falls outside any of these limits receives a `400` response that carries no error code.